The Zoom plugin's Probe SDK runbook warns that API and option naming in the Zoom Probe SDK can drift by version, and it tells developers to validate names against the current Probe SDK reference. For upgrades it singles out two things to re-check: renderer option naming and report field names. It also says to re-check browser compatibility assumptions against current docs. The partner-built Zoom plugin sits in Anthropic's knowledge-work-plugins repository.